**A monthly reminder to re-enter everything**

On the first of each month, a calendar alert tells the developer of a dog-walking scheduler to retype his security sign-offs in claude.ai, in case old ones have been purged.

Storage does not call for that ritual. His sign-offs are attestations on the Security posture page, each recording how the organization stands on a security control. Anthropic stores an attestation's fields (control, value, time and so on) and its comment, the written answer saved with it, until someone clears the attestation or Anthropic deletes them along with the organization.

Retyping has an effect of its own: attesting again replaces the fields unless the save is refused, and the comment is kept, replaced, or deleted. When he wants an attestation removed, clearing it is the step to take. If an error occurs during clearing or replacing, the comment might stay stored.